Structured outputs on the Claude API can serve as an output limit when Claude's response consists of values that application code looks up. Product IDs are the typical example: the code uses each ID to retrieve the product's own data, and end customers see that data in place of free text. This supports a non-promptable offering, one whose product enforces its limits. The schema has to stay constrained, since an open text field in it does not count as a limit.